# Comparing the Two Bundle Plugin Endpoints in Claude Tag

Anthropic's beta organization API for Claude Tag has two endpoints for the Plugins that a Bundle holds. In this API a Bundle holds a list of Plugins, each Plugin has an identifier, and the Bundle is named in the path by `{bundle_id}`. Both endpoints share one path and differ by HTTP method.

| | Get Bundle Plugins | Update Bundle Plugins |
|---|---|---|
| Method | `GET` | `POST` |
| Path | `/v1/organizations/claude_tag/bundles/{bundle_id}/plugins` | `/v1/organizations/claude_tag/bundles/{bundle_id}/plugins` |
| Purpose | Gets the identifiers of the Plugins the Bundle holds | Replaces the Plugins the Bundle holds |

## Reading

Get Bundle Plugins answers the question of which Plugins are in a given Bundle, and it answers with their identifiers.

## Writing

Update Bundle Plugins works by replacement and is controlled by `plugin_ids`. What happens to the Bundle depends on how that field is sent:

- A list of identifiers takes the place of the Bundle's whole list of Plugins.
- Null clears the list, and so does an empty list.
- A request that leaves `plugin_ids` out changes nothing.

Null and omission therefore have opposite effects. Sending `plugin_ids` as null removes every Plugin from the Bundle, while not sending the field leaves the Bundle's Plugins as they were.

The update endpoint does not work on every Bundle. Some Bundles are managed in claude.ai, and a `POST` that tries to update one of them returns 400.